**Chat session and chat message reports in Zoom Team Chat**

For reports on chat activity, the Zoom Team Chat API offers two GET requests whose paths begin with `/report/chat` rather than `/chat`. Calling the sessions path without an ID gets chat sessions reports, and adding a session ID gets chat message reports.

```
GET /report/chat/sessions
GET /report/chat/sessions/{sessionId}
```

Their operation IDs are `reportChatSessions` and `reportChatMessages`, in that order. Together they make up the whole Reports tag in the Zoom plugin's Team Chat reference.